**Why a refused call is missing from a managed hook's log**

A call that Claude Code refuses before it runs leaves no entry in a log written by a managed `PostToolUse` hook. Release 2.1.328 (November 19, 2026) stopped those hooks from firing in that case, which also ruled out rewriting, blocking or stopping at that point. Most refused calls do reach another hook, `PostToolBatch`, but nothing there marks them as refused.